**I'm new to administering a Claude API organization. How do I add a federation rule through the API, and how can I see which rules are already there?**

To add one, call Create Federation Rule with `POST /v1/organizations/federation_rules`. To see the existing ones, call List Federation Rules, which is `GET /v1/organizations/federation_rules`. The path is identical, so only the method changes.

Check your credential before you start. Neither call takes an Admin API key, and both require an OAuth access token with the `org:admin` scope. Running `ant auth login --scope org:admin` gives you one, and a workload identity federation rule is the other way to obtain it.